Which 5.x model can an agent on Anthropic's managed infrastructure use? Haiku offers one, `claude-haiku-5-5`. Sonnet offers `claude-sonnet-5`, `claude-sonnet-5-5` and `claude-sonnet-5-6`, and Opus offers `claude-opus-5`, `claude-opus-5-5` and `claude-opus-5-6`. The Mythos choices are `claude-mythos-5`, `claude-mythos-5-1` and `claude-mythos-5-2`, while Fable has `claude-fable-5`, `claude-fable-5-1` and `claude-fable-5-2`. Each of these is supported by Claude Managed Agents, Anthropic's agent harness in beta.